Not knowing who to bring a finished Claude Cowork plugin to is itself the thing to resolve first: identify the person in your organization who could get it published. How distribution looks for you follows from your admin's setup. One company may have a live catalog of approved plugins and an obvious owner for it, while another has yet to create one. That catalog is the organization's private marketplace.